Anyone who wants to hear from the teams behind Claude after the fact can replay recorded conversations with them. The same set of recordings also includes keynotes and demos. All three kinds of material, which are offered as ready to replay, were captured at the event Code w/ Claude 2026 Tokyo.